**Which Python loop should I start from to follow a session?**

*Self-hosted Claude Managed Agents, Python SDK. The hosted event stream guide's first example looks like the obvious template.*

Skip that one, because it closes the stream at any pause. Use a loop that checks why the session went idle. A `stop_reason.type` of `requires_action` means the session paused for a tool call, so keep reading:

```python
for event in stream:
    match event.type:
        case "session.status_idle":
            if event.stop_reason.type != "requires_action":
                break
        case "session.status_terminated":
            break
```

Here `stream` comes from `client.beta.sessions.events.stream(session_id)`, opened before you send your message. Your code must answer custom tool calls and confirmation requests. A pause on a worker-run tool such as `bash` ends when a worker runs the call. This loop doesn't reconnect, and the server can close a stream after 10 minutes with no events.